After finishing her own audit of a practice support system, a backend developer wants to check her reasoning against someone else's: what was decided for each helper agent, and on what evidence. Anthropic's `anthropics/single-agent-loop-kit` repository keeps both answers in the `plan/` directory of `examples/support-desk/example-run/`, the recorded 2026-10-08 run on the made-up Tamberwick Home support desk.

`plan/PLAN.md` is the plan the audit wrote. It contains a verdict per subagent, the eval and the worklist of changes. `plan/inventory.tsv` has one row per subagent, with the evidence behind its verdict. She can read the plan to see the decisions, then find the matching row in the inventory wherever her verdict differs. The measured results and findings were removed from `PLAN.md` after the run, so they are not there. Because the plan gives away the verdicts, it is meant to be read only after one's own audit.